**How to begin local recording support in a Windows Meeting SDK app**

These steps follow the Windows local recording guide in the Zoom plugin's meeting-sdk skill, part of the anthropics/knowledge-work-plugins repository.

**1. Include the three required headers.**

```cpp
#include <meeting_service_interface.h>
#include <meeting_service_components/meeting_recording_interface.h>
#include <meeting_service_components/meeting_participants_ctrl_interface.h>
```

**2. Write the event listener.** The guide makes this its first step. The listener is a class that inherits from `ZOOMSDK::IMeetingRecordingCtrlEvent` and overrides its virtual callbacks. In the example it is called `MeetingRecordingCtrlEventListener`, and it overrides the cloud recording and smart recording callbacks as well as the local ones, leaving a few of them with empty bodies. Its constructor accepts an optional permission callback of type `std::function<void()>`, which defaults to `nullptr`:

```cpp
using PermissionCallback = std::function<void()>;

MeetingRecordingCtrlEventListener(PermissionCallback onPermissionGranted = nullptr);
```

**3. React when the privilege changes.** The SDK calls `onRecordPrivilegeChanged(bool bCanRec)` when the user gains or loses the privilege to record. The example prints the new state, then runs the stored callback only when `bCanRec` is true and a callback was supplied:

```cpp
void MeetingRecordingCtrlEventListener::onRecordPrivilegeChanged(bool bCanRec) {
    std::cout << "Recording privilege: " << (bCanRec ? "GRANTED" : "REVOKED") << std::endl;
    if (bCanRec && m_onPermissionGranted) {
        m_onPermissionGranted();
    }
}
```

**4. Get the controller.** Recording is driven by an `IMeetingRecordingController`, which the app obtains from its `IMeetingService` by calling `GetMeetingRecordingController()`. With `meetingService` pointing to that service, the guide's code reads:

```cpp
g_recordController = meetingService->GetMeetingRecordingController();
```

The example checks the returned pointer and prints "Failed to get recording controller" when it is null.